# Decision guide: where enforce-voice finds brand guidelines

The `/brand-voice:enforce-voice` command, part of the Brand Voice plugin that Tribe AI built for Claude Cowork, needs brand guidelines before Claude can write anything against them. It gives Claude a fixed search order, and the search ends at the first place where guidelines turn up.

**Were guidelines generated earlier in this conversation?** If so, Claude uses them and looks no further. The command calls this source session context, and it comes first.

**Is a working folder set?** If not, the file check is skipped. If one is set, Claude checks for a local guidelines file inside it:

```
.claude/brand-voice-guidelines.md
```

That path is anchored to the user's working folder. The command forbids treating it as a relative path from the agent's current working directory, and gives the reason: in Cowork, the agent runs from a plugin cache directory.

**Did both places come up empty?** Claude then turns to the user, who is asked to run `/brand-voice:discover-brand`, to run `/brand-voice:generate-guidelines`, or to paste guidelines straight into the conversation.

**Are guidelines now loaded?** From this point Claude follows the instructions of the brand-voice-enforcement skill. The first of them is to analyze the content request on four points: its type, its audience, its key messages and its requirements.